A freelance translator has finished her contract with a publishing house, and Fiona Perera, who manages the publisher's Claude workspace, needs to take her out of it. Fiona wants the exact request for removing one person from one workspace.

The Claude API's beta organization endpoints include Delete Workspace Member for this. It uses the DELETE method on the path for an individual member:

```
DELETE /v1/organizations/workspaces/{workspace_id}/members/{user_id}
```

Fiona substitutes the publisher's workspace ID for `{workspace_id}` and the translator's user ID for `{user_id}`. Both values are part of the path, so the request names the workspace and the person together. Get Workspace Member and Update Workspace Member use this same path with GET and POST respectively, which means the method decides what happens. Fiona sends DELETE when she intends the removal.